A recruiter steps out of a panel interview ten minutes early, and the transcription bot that joined for her vanishes at the same moment. The engineer who maintains the bot is asked why the last part of the call is missing.

The bot-authentication reference in the partner-built Zoom plugin for Claude explains this behavior. The bot joined through the Zoom Meeting SDK with an OBF (On-Behalf-Of) token, which ties a bot to one attending user. That user must be in the meeting, and the bot is immediately disconnected if the user leaves. The other user credential, the ZAK (Zoom Access Key) token, behaves differently: it requires no user presence, and the bot stays connected if the token's owner leaves. The engineer can tell the recruiter that a bot joined with an OBF token drops out as soon as the authorizing user does.